A slow or expensive run invites a quick fix, especially when the timeline seems to explain it. In the Claude Managed Agents beta, though, timings record only when phases and threads ran, leaving out the dependencies that held them up. Before the agent or the client code is changed for better speed, cost or quality, the thing to read is the dynamic workflow the agent wrote for that particular run.